**Getting a 400 from a hand-written schema in Rust, but I don't want to lose my rules**

*My `serde_json` schema for Claude structured outputs has limits such as `minimum` on a few fields. If I delete them by hand, Claude never learns about them. Is there a middle ground?*

There is. Structured outputs make Claude's reply follow a JSON schema sent with the request, and schema features that the API doesn't support return a 400 error. In the Claude Rust SDK, pass the raw schema through `anthropic::json_schema::transform()` before you send it. The function takes the constraints that the API does not support and moves them into the descriptions of the fields. They then travel as description text instead of as schema keywords. Build your `JsonOutputFormat` from the transformed schema and send the request as usual.